**Finished the basic Managed Agents tutorial. Three gaps: reusing one agent setup, tightening network access, and intervening mid-run. Where does each live?**

Each maps to a different part of Claude Managed Agents (beta).

Reuse belongs to the agent, which bundles the model, system prompt, tools, MCP servers and skills. Agent configurations are reusable and versioned. In the Python SDK, the object returned by `client.beta.agents.create` exposes both values:

```python
print(f"Agent ID: {agent.id}, version: {agent.version}")
```

Network access belongs to the environment, where you customize networking and sandbox settings. One example is `limited` networking with `allow_package_managers` set to `True`.

Intervention goes through the session event stream, which lets your application handle events and steer the agent while it is still running.